# Questions about script execution and risky actions in the browser toolset

These answers apply to the beta browser toolset in the Claude Python and TypeScript SDKs. A *member* is one action that Claude can call, and `confirm` is the callable you pass to approve or refuse calls.

**Can Claude call `javascript_exec` out of the box?**
No. It is disabled by default, as is `file_upload`. If you enable either and supply no `confirm` callable, constructing the toolset fails with a configuration error.

**With `javascript_exec` off, is script execution impossible?**
It is still possible. A `navigate` call whose URL starts with `javascript:` runs script in the current page whether or not that member is enabled.

**Wouldn't `confirm` catch that?**
It receives the call as a `navigate`. A callable that asks only about `javascript_exec` and `file_upload` and approves everything else would let it through. Your driver, the code that operates the browser, must refuse `javascript:` URLs. In Anthropic's example setup, the URL policy, which checks the URL in a `navigate` call, rejects them before `confirm` runs.

**I have a `confirm` callable. What else does `javascript_exec` need?**
It needs egress rules, meaning network rules that limit the browser's outbound connections to the hosts the task requires. A script can send page content to any address within the browser's reach, so leave the member off until those rules exist.

**Which member name identifies a purchase?**
None does. Buying something, sending a message and accepting terms all happen through ordinary members such as `left_click` and `type`. If a person must approve those actions, `confirm` has to ask about those members as well.